A researcher studying fundamental biology who hears "How widely will this be used?" from reviewers is being judged by a technology metric. The fix is to declare plainly that the project is basic science and to open with the fundamental process whose understanding it updates, noting that the process is conserved across many systems. Anthropic's bio-research plugin lists this as the first common metric mismatch in Phase 6 of Optimization Function Selection, a reference in its scientific-problem-selection skill.